A developer who wants a web application to show its own video interface around a real Zoom meeting has a dedicated guide in Anthropic's anthropics/knowledge-work-plugins repository on GitHub. It belongs to the partner-built Zoom plugin, which helps Claude plan, build and debug Zoom integrations, and it sits among that plugin's use-case guides under the title "Custom Meeting UI (Web)".